The Claude bill at a mobile game studio jumped last week, and nobody knows why. The studio runs character dialogue, a support bot and an overnight translation job, each with its own API key. One engineer proposes switching them off in turn to see which one moves the number.

No such experiment is needed. The Usage and Cost Analytics API, in beta with the `analytics-usage-cost-2026-08-24` beta header, can filter and group its results. Dimensions include model, workspace, API key, and the user or service account behind each request.

The engineer can query `/v1/organizations/analytics/cost` grouped by API key to see which of the three features grew. Filtering to that key and grouping by model, or by user or service account, narrows the cause further. The `/v1/organizations/analytics/usage` endpoint supports the same kind of breakdown.